**Why `hooks` in skill frontmatter stay out of the manifest**

Declare `mcpServers` and `hooks` in the frontmatter of a plugin's top-level `SKILL.md`, upload it through the Plugins API for Claude Enterprise, and only `mcpServers` is merged into the plugin manifest. The `hooks` remain with the skill. Component keys such as `commands` are merged the same way as `mcpServers`, but a value already present in `plugin.json` takes precedence over the frontmatter's value.